Recognizing personal warning signs, knowing what helps with coping, having people to contact, and making one's environment safer can all be gathered into one brief guide. Claude's crisis support resources offer that guide as the safety plan. It does not replace live help: a person who is currently in crisis or considering self-harm should find a helpline through claude.findahelpline.com, and immediate danger calls for emergency services.